**Worked example: separate Claude Managed Agents environments for charting and web development**

A team runs two kinds of jobs on Claude Managed Agents (beta). One agent draws charts with Python libraries, and another builds front-end prototypes with npm modules. Since the package sets differ, the team gives each job its own environment. An environment is a reusable configuration template from which containers are started in Anthropic's infrastructure; scaling, container lifecycle and work orchestration are Anthropic's job.

Each environment needs a network policy. `unrestricted` allows all outbound traffic apart from a general safety blocklist. `limited` blocks everything until it is opened through `allowed_hosts`, `allow_package_managers` or `allow_mcp_servers`. The team picks `limited` for charting and `unrestricted` for prototyping. In the TypeScript SDK, which adds `managed-agents-2026-04-01` automatically:

```ts
const charts = await client.beta.environments.create({
  name: "data_viz",
  config: {
    type: "cloud",
    networking: { type: "limited", allow_package_managers: true },
  },
});

const web = await client.beta.environments.create({
  name: "web_dev",
  config: {
    type: "cloud",
    networking: { type: "unrestricted" },
  },
});
```

The charting environment sets `allow_package_managers: true` because the flag is `false` unless stated, and it is what opens registries such as PyPI and npm. It becomes mandatory once the environment uses `packages`: under `limited` networking, a request with `packages` and without the flag is rejected with a 400. Putting the registry's hostname into `allowed_hosts` does not substitute for it.

From then on, each new session points at one of the two templates. `environment_id` is required at session creation, so a charting session passes the ID of `data_viz` and a prototyping session passes the ID of `web_dev`. Many sessions can reuse the same environment.